Hannah, who manages the Connectors Directory listing for a language-learning service, typed `example.com` as a trusted link destination. Learners still get a confirmation prompt in Claude whenever they click through from the lesson panel to the site.

Her entry has the wrong shape, so it's ignored. The **Allowed link URIs** field, which lets a directory connector's MCP App open `ui/open-link` destinations without the **Open external link** modal, accepts exactly two kinds of entry: an HTTPS origin or a custom URI scheme. Anything else has no effect, including bare hostnames like `example.com`, `http://` origins, and malformed values. Valid entries look like this:

```text
https://example.com
example-app
```

Hannah should replace her bare hostname with `https://example.com` and update the listing. Clicks that lead to that host can then bypass the modal.